**Self-test: what gets measured in a Claude API latency search, and what doesn't**

Each case concerns the measured search, a method that compares many latency changes (levers) for a Claude API workload on an eval.

**1. A developer has an approved measuring budget and a long list of ideas, but no eval for the workload. Start the search?**
No. The method needs a covering eval, a wish to weigh many changes, and a budget approved or about to be. With one missing, the approach is to try one change at a time.

**2. A cached availability table shows a lever as unsupported. Drop it?**
Not yet. Confirm on the lever's current documentation page first. Skipping is the single decision that the eval cannot later reverse.

**3. The requester names a lever that was not on the draft list. Include it?**
Yes. The search takes in whatever fits the workload's shape, whatever was asked for by name, and any newer lever.

**4. Nobody named a cost limit per task or asked for speed at any price. A paid lever looks promising. Measure it?**
Ordinarily not. It is priced and described without being run. A pairing that could remain within the limit is the exception and does get measured.

**5. Same situation, but the candidate is a higher effort level or a larger model. Leave it unmeasured too?**
No. It is a paid lever, but what it costs per task only becomes known by running it. The sweep over model, effort and thinking gives it the quick first pass, and the cost observed there is what it is judged on.